**Test plan: duplicate handling in a Go client for Claude Tag domain entries**

These cases check how a Go integration reacts when the Claude Tag API reports a duplicate. The API is in beta (header `anthropic-beta: experimental-claude-tag-2026-10-21`) and open to Claude Enterprise organizations only. A domain entry belongs to a Bundle and allows or blocks requests. Its `match` and `action` fields are spelled `Match` and `Action` in Go.

**Setup.** The Bundle holds entry A, which blocks `one.example.com` and `two.example.com`, and entry B, which blocks `three.example.com`.

**Case 1: add a copy of A.** Expect status `409`, the code `domain_already_exists`, and the message "another Bundle Domain of the bundle has the same match and action". `error.details.domain_id` should hold A's ID. The client passes if it adopts A, since A already has the effect that was requested.

**Case 2: add A with its two hosts swapped.** Expect the same error. List order inside `Match` plays no part in the comparison, so the reordered entry is still a duplicate.

**Case 3: update B so that its `Match` and `Action` equal A's.** Expect `domain_already_exists` with A's ID again. B must be unchanged and still block `three.example.com`. The client must not report success. It deletes B only if A is meant to replace B.

**Case 4: other domain errors stay out of the duplicate path.** Feed the handler `domain_read_only`, `domain_limit_exceeded`, and `credential_host_restricted` from a domain entry request. All three come with status `400`. `domain_already_exists` is the single domain error that uses `409`, so none of the three should be treated as a duplicate.